`max_uses_exceeded` is the error code that the Claude API places in a `web_fetch_tool_result` when Claude calls the web fetch tool directly more times than its `max_uses` parameter allows. That parameter limits fetches in a single turn. The outcome differs when the extra calls come from code execution: in that case the code execution run ends with an error.